For `oauth_scope`, a Workload Identity Federation (WIF) rule on Claude Platform takes one of five values. WIF exchanges an identity provider's JWT for a short-lived Anthropic access token, and the scope on the matched rule decides which endpoints that token can call. Three values begin with `workspace:`, namely `workspace:developer`, `workspace:inference`, and `workspace:manage_tunnels`. The remaining two are `org:admin`, for the Admin API, and `flagged_messages:read`, for the Safety Cases API endpoint that reads a flagged message.